The Claude Console's deploy command for an Enterprise Frontier Safeguards (EFS) storage stack follows this pattern, with your values filled in and possibly extra options:

```bash
aws cloudformation deploy --stack-name anthropic-storage-<RoleDigest value> \
  --region us-east-1 --template-file <this file> \
  --capabilities CAPABILITY_NAMED_IAM \
  --parameter-overrides OrganizationId=... BucketName=... RoleDigest=...
```

It creates the Amazon S3 storage setup as one CloudFormation stack from the unmodified template file. If the Console shows a region other than `us-east-1`, put that one after `--region`, because a bucket outside the region entered in the Console fails "Test setup", the Console's check of the finished setup.